# Troubleshooting: "SSH host key verification failed" in Claude Desktop

**Applies to:** SSH remote sessions in Claude Desktop. The host's key is one of three things that can block such a connection, alongside the organization's allowlist and the device's SSH client.

**Symptom:** The error card is titled "SSH host key verification failed". When the app connects with its built-in SSH client, the connection test words the failure as "Host key changed or not trusted".

**Cause:** Either the host presents a changed key, or its key is not in `~/.ssh/known_hosts` on the device and nobody trusted it in the app.

**Standard fix:**
1. Open a terminal on the device and connect to the host.
2. Check the current key and record it.
3. Retry the session in Claude Desktop.

**Exception with the device's OpenSSH client:** If `StrictHostKeyChecking yes` applies to the host, the terminal connection in the standard fix doesn't record the key. Use one of these routes instead:
- Check the key, then add it to the system-wide `known_hosts` file.
- Give the host a certificate from your host certificate authority.

**Exception with the built-in client:** This client fails the check whenever it can't run the `ssh-keygen` program, even for a key that is already known. A correct entry in `known_hosts` therefore doesn't rule out this error. If something on the device blocks `ssh-keygen`, such as an application control policy, allow the program to run.